**Decision guide: which Claude Code 2.1.301 and 2.1.302 changes concern an administrator**

Anthropic's changelog for Claude Code, its agentic coding tool, records several changes for people who manage a team's setup. Each question below points to the one that applies.

**Does the team use standalone Claude Design?** Standalone Claude Design is the product at claude.ai/design. Claude Code 2.1.302 added a notice to two commands, `/design-sync` and `/design-login`, stating that it closes by December 14, 2026.

**Does someone manage Claude Tag?** According to the 2.1.302 changelog, Claude Tag admin settings now arrange Claude's access under four tabs, named Bundles, Connectors, Skills and plugins, and Channels.

**Does the organization have many GitHub accounts or repositories?** The same changelog entry set says that repository search in Claude Tag admin settings was improved in two ways. It covers up to 100 connected GitHub accounts, and it finds private repositories beyond the first 5,000 of a GitHub App install.

**Is it necessary to know why a tool call was decided a certain way?** In auto mode a classifier makes decisions on tool calls, and permission rules make decisions too. Claude Code 2.1.301 put `classifier_verdict` and `permission_mode` on OpenTelemetry `tool_decision` events so that the two can be told apart.

**Is the specific rule behind a block needed?** Version 2.1.301 also added `classifier_category` to `tool_decision` events. It identifies the built-in rule that a classifier block matched, on the condition that `OTEL_LOG_TOOL_DETAILS=1` is set.